Besides its rate limit, fast mode on Claude Platform has ramp limits of its own. They come into play after fast mode usage increases sharply, and requests may then receive a `429` error although the organization remains under its fast mode rate limit. A `429` on a `speed: "fast"` request is therefore not proof that the rate limit has been exhausted. Fast mode is the premium option for higher output tokens per second.